A QA tester exports sample arguments for an MCP server's load test, passes the file to the command, and gets exit code `1` with `load_args_invalid`. His export put one bare word on each line.

The MCP Inspector's `--load-args-file`, which feeds each call of a `--load` run a row of arguments, expects NDJSON in which every line is a JSON object. A file that can't be read, or a line that isn't a JSON object, exits `1` with `load_args_invalid`. Rewriting each line as an object fixes his case:

```json
{"query": "invoices"}
{"query": "refunds"}
```

One more limit matters if he later moves to a weighted mix of tools, resources and prompts with `--load-scenario`. That flag can't be combined with `--load-args-file`, because scenario steps carry their own `args`.